**Q: Okay, newbie question! I fetched a prompt from an MCP server in my Python client and I expected one string, but I got something called `messages`. What am I supposed to do with that?**

Send them to Claude. A prompt in MCP (Model Context Protocol) is a set of user and assistant messages, so fetching one gives you messages. Here is the client method that retrieves a prompt by name:

```python
async def get_prompt(self, prompt_name, args: dict[str, str]):
    result = await self.session().get_prompt(prompt_name, args)
    return result.messages
```

The messages in `result.messages` form a conversation that can be fed directly into Claude. The arguments you supplied in `args` have already been interpolated into them, so if you asked for a formatting prompt for a particular document, that value is already in the conversation.